**The `env -u` prefix for `docker compose` commands**

The prefix `env -u ANTHROPIC_BASE_URL -u ANTHROPIC_API_KEY -u ANTHROPIC_AUTH_TOKEN` keeps your shell's values of those three variables from reaching a self-hosted Claude Managed Agents server. Without it, `docker compose` commands can carry the values through. Put the prefix in front of each `docker compose` command, for example when starting the stack:

```bash
env -u ANTHROPIC_BASE_URL -u ANTHROPIC_API_KEY -u ANTHROPIC_AUTH_TOKEN docker compose up --build -d
```